A diagram embedded in an uploaded DOCX report is something Claude cannot see, so questions about that diagram can't be answered from the image. The reason is how Claude treats every document that isn't a PDF: it extracts just the text. Embedded images in these non-PDF documents are neither read nor interpreted.